Newfront's benefit assistant is a Claude-powered tool that gives employees instant answers about coverage limits, eligible expenses and life event changes. It is available 24/7, so employees do not wait on HR emails or business hours. Gordon Wintrob, co-founder and CTO of the insurance platform Newfront, said: "Whether it's questions about prescription sunglasses coverage or help during a divorce, the assistant handles sensitive inquiries privately and accurately."